**One JSON shape does not serve every hook event**

After writing a script that vetoes commands before Claude Code runs them, a backend developer wants a second check for the moment Claude finishes responding. She plans to copy the first script's JSON output unchanged.

That output has the wrong shape, because Claude Code hooks, the shell commands run at lifecycle events, use different decision patterns by event. In each case the hook exits 0 and prints JSON to stdout, but the field moves:

| Event | Decision field |
| :- | :- |
| `PreToolUse` | `hookSpecificOutput.permissionDecision` |
| `PostToolUse`, `Stop` | top-level `decision: "block"` |
| `PermissionRequest` | `hookSpecificOutput.decision.behavior` |

Her new check belongs on `Stop`, which fires when Claude finishes responding, so its decision goes at the top level:

```json
{"decision": "block"}
```

Hooks with `type: "prompt"`, which run a single-turn LLM evaluation instead of a shell command, handle output differently.